An internal operations tool at a logistics company sends prompts to Claude in several workspaces and also manages keys through the Admin API. To save effort, its developer put one shared set of headers on all outgoing traffic, and now one kind of call or the other gets rejected.

The tool's Claude calls use a Developer API key scoped to the organization. Because that kind of key works in several workspaces, every Claude API request has to say which one it targets, using this header:

```
anthropic-workspace-id: wrkspc_01AbCdEfGhJkLmNpQrStUvWx
```

Admin API requests follow the opposite rule: they refuse `anthropic-workspace-id`, so the header must be absent from them. A single header set can't satisfy both. The developer needs two paths, one that adds the workspace header to Claude API calls such as Messages requests, and one that omits it for Admin API calls.